"Can you get it to us by Friday?" A caller puts this to someone on the order desk of an industrial parts distributor, who has to enter the order and give an answer that will hold up.

For companies on Infor M3, the Infor Industry AI for Claude plugin includes `m3-customer-service-rep`, a component that runs a customer service rep's rush or expedited orders. Its Claude marketplace listing describes the work: capture and create the order, check credit, stock and supply, and then "meet the requested date or say honestly that it cannot be met."

For the Friday request, the outcome is either an order that meets the date or a plain statement that the date is out of reach. The listing also says that the plugin uses live M3 data and keeps every change behind an explicit yes. The M3 connector (M3 BE MCP) is required.